**Using AWS credentials to read a flagged Claude message**

With an access key ID, a secret access key and a session token from AWS, curl can retrieve a message flagged for review through Claude Platform on AWS. The sample request has no bearer token in it; curl signs the call instead:

```bash
curl https://aws-external-anthropic.$AWS_REGION.api.aws/v1/compliance/review/items/$ITEM_ID \
    -H 'anthropic-version: 2026-10-21' \
    --aws-sigv4 "aws:amz:$AWS_REGION:aws-external-anthropic" \
    --user "$AWS_ACCESS_KEY_ID:$AWS_SECRET_ACCESS_KEY" \
    -H "x-amz-security-token: $AWS_SESSION_TOKEN" \
    -H "anthropic-workspace-id: $ANTHROPIC_AWS_WORKSPACE_ID"
```

That signing scheme is AWS SigV4, applied here to Get Review Item in the beta Compliance API.